A concert venue routes incoming email with the Claude API and needs only a category and a one-line reason. Replies arrive as small essays, even for spam. The developer's workaround discards everything after the first sentence, which leaves the bill unchanged.

Long visible responses are cut with three measures. First, the prompt specifies the output shape with an example, such as "Category: refund. Reason: show was rescheduled." Second, `max_tokens` serves as a backstop in case a reply runs on; the example does the main shaping. Third, a stop-sequence sentinel gives an early exit: the prompt tells Claude to write a fixed marker when there is nothing to route, and that marker is set as a stop sequence so the response ends there.

Output-token hygiene of this kind counts as a free win, lowering spend without lowering quality, so it comes before changes to `effort` or model.